Printing what a sandbox shell command wrote means descending two levels into a code execution response on the Claude API. In Python:

```python
for item in response.content:
    if item.type == "bash_code_execution_tool_result":
        result = item.content
        if result.type == "bash_code_execution_result":
            print(item.tool_use_id, result.return_code, result.stdout, result.stderr)
```

The outer block links to its `server_tool_use` call through `tool_use_id`. The inner object also has a `content` list of captured files, which is `[]` after a command such as `ls -la | head -5`. That inner object is the `bash_code_execution_result`.